Claude in Chrome changed in two ways with Claude Code 2.1.290. A project's settings files can no longer turn it on; the remaining ways to enable it are the `--chrome` flag, the `/chrome` command and the user's own settings. In addition, a `browser_batch` call now gets 90 seconds before it is reported as timed out, up from the earlier 60.